Yuki wants to change one ordinary setting on a plugin in the Claude Code VS Code extension. The same form holds a secret she entered last month, and she doesn't have the value handy. She fears that saving will wipe it.

In the form that **Configure options** opens from the plugin's row in the `/plugins` dialog, sensitive text fields are masked, and a secret saved earlier shows **(unchanged)**. Leaving that field blank keeps the saved value, so Yuki edits the setting she came for, leaves the secret's field empty, and saves.

After she saves changes in that form, the open sessions reload their plugins, and the plugins dialog shows the message **Restart Claude to apply plugin changes**.